In the `onboarding` skill of the Claude for Manufacturing plugin, the interview's group numbers line up with the step numbers in the skill's `SKILL.md`. Three topics have files of their own. The document drop, which is group 2, is described in `document-intake.md`. Time configuration, group 4, is described in `time-config.md`. Connector options, which are Step 12, are described in `connector-options.md`.